The `rubric` object of a `user.define_outcome` event (the graded-goal event in Claude Managed Agents, beta) accepts two shapes, told apart by `type`. The `text` shape carries the Markdown criteria inline in `content`. The `file` shape carries a `file_id` for a rubric uploaded once with `client.files.upload(...)`, so that it can be reused across sessions. In Python:

```python
inline = {"type": "text", "content": RUBRIC_MD}
uploaded = {"type": "file", "file_id": rubric.id}
```